Devi hosts a podcast and has been invited to refer listeners to a language-learning service that bills monthly. Before agreeing, she asks whether she would earn only on a listener's first payment or on the renewals too.

If the service runs its program through Hermoso, the answer can include the renewals. The listing for Hermoso Creators & Affiliates, a plugin in the Claude marketplace, states that commission in a Hermoso affiliate program can keep paying on a customer's later payments for up to 60 months. An affiliate program here pays commission on sales, and each approved affiliate gets a code and a tracked link. The listing says commission "can" continue and gives 60 months as the upper limit, so Devi should ask the service how long commission lasts in its own program.